Blocking a GitHub host in a Claude Tag Bundle leaves Claude's Git operations on GitHub and its GitHub API requests untouched when the environment is hosted by Anthropic. Allowing the host has no effect on them either, since domain entries (the rules set through the beta, Claude Enterprise-only Claude Tag API) don't cover those requests. The setting that does decide them is the set of repositories that Claude can use.